The subtitle service's command-line helper stops listening too soon. It kicks off a long caption-alignment job through the agent, sees the session go quiet, and leaves its loop before the agent has said anything about the outcome.

The bug is breaking on every `session.status_idle` event. In Claude Managed Agents (beta header `managed-agents-2026-04-01`), that event carries a stop reason that the client has to inspect. `requires_action` means that a tool call waits on the client, so the turn isn't over and the program should keep reading. `end_turn` shows that the turn is finished. The Python branch becomes:

```python
case "session.status_idle":
    if event.stop_reason.type != "requires_action":
        print(f"Session idle: {event.stop_reason.type}")
        break
```

A run that completes normally ends with the line `Session idle: end_turn`. Other stop reasons also end this loop, and the printed line names them.